A team that has just found a cheaper model-and-effort pairing for its Claude app usually holds two sets of numbers: those from the runs that picked the pairing, and those from new runs made afterward. Only the second set belongs in the published savings and quality claims, averaged rather than cherry-picked. Eval scores swing on sampling alone; one measured winner scored 11 of 20 when chosen and 6 of 20 on a later repeat. The averaged later runs are the fresh-run means of the pre-registered confirm.